The Model Context Protocol (MCP) specification revision `2026-07-28` has no negotiation handshake between client and server. A client states its protocol version on every request it sends, and the server decides to accept or reject each of those requests independently of the others. When the server supports the requested version it returns a result, and when it does not it returns an `UnsupportedProtocolVersionError`.